Daniel inherits a small signing service and is told that its keys were handed to Anthropic directly, with no web address to fetch them from. He wants to confirm that the keys on record are the ones his service uses today.

The place to look is `jwks.inline` in the `anthropic_federation_issuers` data source of the Anthropic Terraform provider. An issuer's `jwks` attribute describes how signing keys are obtained for signature verification, and `inline` is one of its three nested attributes, alongside `discovery` and `explicit_url`. It has a single attribute, `keys`, which holds inline JWK (JSON Web Key) objects.

```hcl
data "anthropic_federation_issuers" "all" {}

output "inline_keys" {
  value = { for i in data.anthropic_federation_issuers.all.items : i.id => i.jwks.inline }
}
```

`keys` is read-only, and its type is String rather than a list of nested attributes.